**What the runner's user can and can't reach on a VM**

Under the example nftables rule for Claude Code runners behind the self-hosted Agent Proxy (public beta), a runner running as `claude` on a Linux VM can connect to `<proxy-ip>` on TCP 8443, to addresses in the `direct_api` set on TCP 443, and to loopback ports other than 22 and 53. TCP and UDP port 53 (DNS) and loopback port 22 (SSH) are rejected, packets with a non-local source address are dropped, and anything unlisted is rejected. Other accounts are accepted. Two `output` lines make that split and hand the runner's traffic to the chain named `runner`:

```text
meta skuid "claude" jump runner
meta skuid != "claude" accept
```